A researcher who wants Claude to call scientific tools, such as protein databases, literature indexes and drug property models, can get more than 600 vetted ones from a single integration. Access depends on Claude's support for local connectors delivered through a desktop extension, and the extension is installed inside the Claude Desktop App. The extension that supplies this library is the ToolUniverse integration, also called the ToolUniverse MCP.